A property management company stores the desired build of each plugin in a config file. One row is blank, another says `latest`, and a third holds an ID pasted from a different plugin. All three switches fail.

The Claude Enterprise Plugins API is strict about `POST /v1/organizations/plugins/{plugin_id}`, the request that chooses which version members are served. Its body must have exactly this form:

```json
{"served_version_id": "pluginver_01Jd5sK2nQ8wE4rT6yU1iO3p"}
```

The blank row produces a missing or `null` value, and both return `400`. So do the literal `latest`, a value without the `pluginver_` prefix, and any extra field in the body. The pasted ID is well formed but is not a version of this plugin, which returns `404`.

Valid IDs come from `GET /v1/organizations/plugins/{plugin_id}/versions`, which lists that plugin's versions newest first. A successful switch pins the plugin with no way to unpin it.